**Workshop plan: building and testing a PDF Agent Skill in Python**

This session teaches four habits for Agent Skills, which are directories of instructions and scripts that Claude uses through a main `SKILL.md` file. Participants work in pairs on a small Skill that reads PDF files.

**Exercise 1: dependencies.** Hand out a draft containing the line "Use the pdf library to process the file." Ask what it takes for granted. The answer is that it assumes installation. Pairs rewrite it to say "Install required package: `pip install pypdf`" and add the usage:

```python
from pypdf import PdfReader
reader = PdfReader("file.pdf")
```

Mention that claude.ai can install packages from PyPI, while the Claude API has no runtime package installation.

**Exercise 2: script quality.** Each pair swaps scripts with another and reviews them against three questions. Does the script solve the problem, or does it defer to Claude when something goes wrong? Is the error handling explicit, with messages that help? Is the script clearly documented?

**Exercise 3: safeguards.** Pairs mark the critical operations in their Skill, such as writing values into a form, and add a validation or verification step to each. They then mark the quality-critical tasks and add a feedback loop to those. A useful model for the validator's output is "Field 'signature_date' not found. Available fields: customer_name, order_total, signature_date_signed", which points to the specific problem.

**Exercise 4: testing.** A successful run on one model does not clear a Skill for sharing. Each pair creates at least three evaluations and tests with Haiku, Sonnet and Opus. They also run real usage scenarios drawn from their own work. Where a team is involved, its feedback gets incorporated, and in this session the comments from the script swap fill that role.